The Models API gives developers programmatic access to a Claude model's limits and capabilities. Claude Sonnet 5.5, whose Claude API ID is `claude-sonnet-5-5`, is one of the models that can be queried this way. An application can ask the Models API for this information in code instead of having someone look the values up manually.